Claude Platform's async tools have seven pages, all under `https://platform.claude.com/docs/en/agents-and-tools/tool-use/`:

- `async-tools.md`
- `make-tool-calls-async.md`
- `async-tool-loop.md`
- `handle-async-tool-output-safely.md`
- `manage-async-tool-calls.md`
- `async-tools-with-other-features.md`
- `async-tool-errors.md`

They sit beside `overview.md`, the general tool use page for the Claude API, which covers the schema for tool definitions, the `tool_choice` options and the handling of tool results.